The PopHIVE Public Health Data plugin in the Claude marketplace provides five tools for working with PopHIVE's public health datasets. Its listing names them in this order:

```
filter_data
compare_states
time_series_analysis
get_available_datasets
search_health_data
```

The plugin that offers these tools gives access to near real-time data from PopHIVE dashboards, including immunizations, respiratory diseases and hospital capacity.